**Q: Is there a concrete case of a Slack message to Claude Tag becoming a shipped feature? How long did it take?**

Orderful's case took about two days, as the Claude Tag guide for startups (November 13, 2026) reports it. Orderful is an EDI platform that connects companies with their trading partners through an API or the browser. Its web app didn't support one document type, the 753. The request sat in the backlog, and shipments for one large retailer were delayed.

A PM tagged Claude in Slack. Claude asked for real examples of the document, then opened a draft pull request adding 753 support. The next morning it filed a ticket and opened a second PR for the accompanying 754, the retailer's response. Both were in production about two days after the Slack exchange.